**The `Anthropic\Bedrock` namespace**

`Anthropic\Bedrock` holds the two Amazon Bedrock clients of the Anthropic PHP SDK, and each matches one way of reaching Claude on Bedrock:

| Class | Bedrock integration |
|---|---|
| `Anthropic\Bedrock\MantleClient` | `bedrock-mantle` |
| `Anthropic\Bedrock\Client` | `bedrock-runtime` (the `InvokeModel` API) |

The class with the plain name `Client` is the `bedrock-runtime` one. For `bedrock-mantle`, the class name carries the word `Mantle`.